A climbing gym's lawyer faces an injury suit from a member who knew the wall was dangerous and later skipped steps that could have limited his losses. Two separate defenses in the claim-chart skill's element templates, within the litigation-legal plugin of Anthropic's claude-for-legal repository, address those facts. Failure to mitigate damages has three baseline elements: the plaintiff could have reduced damages by reasonable effort, the plaintiff failed to make that effort, and the amount by which damages could have been reduced. Assumption of risk also has three: the plaintiff's actual knowledge of the risk, the plaintiff's voluntary acceptance of it, and an injury resulting from that risk. The lawyer charts each defense on its own, noting that mitigation needs evidence of an amount. The lists are baselines; the jurisdiction's pattern jury instruction or statute controls.